`make enforce-check` is an optional step in the `openshell-policy/` demo of anthropics/claude-quickstarts, and it needs no API access. It starts one throwaway sandbox, sends four requests, and checks the OpenShell gateway's own log for the four decisions that a proof predicts. A missing decision has two possible causes: the gateway is not enforcing what the prover proved, or egress from the host intercepts TLS so that no request-level decision is logged. Setting `CHECK_URL=http://...` tries a plain-HTTP host. If the check still fails, proofs on that OpenShell version should not be trusted.